# Comparison: Tracking Legal Labor Versus Doing It

Anthropic's customer case study of Eve Legal contrasts earlier software for plaintiff law firms with Eve's Claude-based platform.

| | Earlier industry software | Eve Legal |
|---|---|---|
| Relationship to labor | Typically focused on tracking it | Started, per CEO and Co-Founder Jay Madheswaran, to take on the profession's heavy manual labor |

Madheswaran drew a second contrast, between two questions. The one Eve rejected was "How can an attorney work with AI to do this task?" Having gone "all-in on AI from the start," Eve wanted attorneys to ask, "What work do I need to approve that Eve has already done for me?"

Taking on the labor shows up at three levels.

**The case.** Claude dissects files that stretch to 70,000 pages and drafts demand letters in each firm's house style.

**The firm.** Claude analyzes operations and lawyer performance. Each night it monitors thousands of cases across a firm, then deploys agents according to what it finds. In the month before the case study, Eve widened its scope from managing cases to optimizing firms, adding attorney workloads, case prioritization, and revenue projections.

**Eve itself.** Claude-built dashboards alert the company's finance team when a workflow such as writing a demand draft costs more week over week.

The roadmap stated at the time pointed further in the same direction. It listed deeper agentic workflows, multi-step drafting, and agents that learn from firm feedback on matters from writing style to case strategy. Chief Product Officer Matt Noe said the aim was personalization per case, per lawyer, and per organization.